An upgrade ticket for a community theater's program-notes writer lists two tasks: move from `claude-sonnet-4-6` to `claude-opus-5-5`, then strip the opt-in value from requests, "since the newer model should have this fully released". The tool relies on an agent that rewrites notes until an independent check passes them.

The first task is fine. Both models are supported for outcomes in Claude Managed Agents, the feature that pairs an agent with a grader and a rubric. The second task rests on a mistake. Outcomes have beta status on every model, so no choice of model moves them out of beta.

The ticket should be edited to keep the required beta header `managed-agents-2026-04-01` after the switch. Beta status holds on the Claude API, Claude Platform on AWS and Claude Models on Google Cloud (Anthropic managed) alike.